**An empty list that C# thread code cannot skip**

No messages exist yet when a new chat opens, but C# code must still state that. Setting up the helper for Claude's message threads (beta, server-side conversation storage) demands a value for `Messages`, and an empty collection satisfies it. Turns follow as awaited calls. The setup call, available from `Anthropic` 13.2.0, is the `Thread` extension method found in `Anthropic.Helpers.Beta`:

```csharp
var thread = client.Beta.Messages.Thread(
    new ThreadCreateParams { ..., Messages = [] });  // Messages is required
await thread.Send(...);
```